**`s3_uri` on an `s3_mount` resource (Claude Managed Agents on Amazon Bedrock, beta)**

`s3_uri` identifies the S3 folder that an `s3_mount` resource mounts into the session's sandbox. Its form is `s3://bucket/folder/`, with one or more folder names after the bucket. The length limit is 1024 characters, counted with any `{session_id}` template variable filled in with the session's ID. The bucket must be a general purpose bucket given by its name, not an access point alias, and the same bucket rule holds for `s3_object` resources.

```json
{"s3_uri": "s3://my-bucket/projects/alpha/"}
```